No more than three follow-up offers, and none the owner has already turned down this session: those limits apply after a 30-day content brief is approved. To check whether last month's push paid off, the offer is "is my marketing working," handled by `growth-pulse`. For a one-shot campaign built from the brief, it is "run this brief," handled by `canva-creator`. The natural next move, producing the standing calendar and posts, is "make the content," handled by `social-content-engine`. These suggestions come from the content-strategy skill in Anthropic's Small Business plugin.